Claude's browser use tool has two clear triggers: the task involves acting on webpages, or the pages build their content with JavaScript. In both cases your application runs a browser and Claude directs it. Without either trigger, consider the web fetch tool and the web search tool. They cover reading pages you can point Claude to and finding sources on the web, and they are lighter because they are server tools, meaning the Claude API runs them and you have no browser to operate.